**I've been removing Agent Skills we rarely use so Claude has more room in context. Is that worth the effort?**

For context reasons alone, there is little to gain. Until an Agent Skill is triggered, only its name and description occupy context, so you can install many Skills without a context penalty.

Those two fields are the Level 1 metadata, the discovery information in the Skill's YAML frontmatter. This level is always loaded: Claude reads it at startup and includes it in the system prompt, at roughly 100 tokens per Skill. A rarely used Skill therefore costs you its `name` and `description`, while its instructions and bundled files stay on the filesystem until they are needed.